New hires on a museum's audio-tour team receive an onboarding guide. Its author, whose agent drafts tour scripts and revises them against a checklist, has left three blank rows for data terms, one per URL path that the app calls, on the assumption that each path differs.

One row is enough. The app runs on Claude Managed Agents (beta), and a single set of data handling terms applies to these endpoints:

- `/v1/agents`
- `/v1/sessions`
- `/v1/environments`

Requests to them are not eligible for HIPAA. They are also not eligible for zero data retention (ZDR), with one exception: self-hosted Managed Agents under Legacy ZDR. The checklist-driven revision is the outcomes feature, in which a grader scores the agent's work against a rubric, and it comes under the same terms. Sessions are stateful resources whose transcripts persist until the developer deletes them.